**New to async tools. While one long call is in progress, is the whole conversation frozen?**

No. Anthropic's async tool loop tutorial for the Claude Messages API has two tools that show this. The slow one, `run_tests`, is started in the background and answered immediately with a running result, a `tool_result` whose status says that work continues. The quick one, `list_packages`, gets its final result at once, even while the tests are still going. In the Python version the two results look like this:

```python
{
    "type": "tool_result",
    "tool_use_id": tool_use_id,
    "content": f"Started the tests of {package}. They are still running.",
    "status": "running",
}

{"type": "tool_result", "tool_use_id": call.id, "content": "api, web"}
```

The final test summary follows later as a late result for the original `run_tests` call.